**Q: Am I right that cameras, mics and speakers all have the same methods in the Zoom Video SDK for Windows?**

Yes, for the device objects. The Zoom plugin's Windows API reference, part of the partner-built plugin in `anthropics/knowledge-work-plugins`, lists the same three methods for `IZoomVideoSDKCameraDevice`, `IZoomVideoSDKMicDevice` and `IZoomVideoSDKSpeakerDevice`. The identifier comes from `getDeviceId()` and the name from `getDeviceName()`, and both return `const zchar_t*`. The third method, `isSelectedDevice()`, returns a `bool`. They remain three separate interfaces. The camera list comes from `getCameraList()` on `IZoomVideoSDKVideoHelper`, while `getMicList()` and `getSpeakerList()` on `IZoomVideoSDKAudioHelper` supply the microphones and speakers.